One overlooked workspace is enough to keep a Claude API user profile delete failing with a `400`, since all workspaces with that end customer's profile attached must be archived first. A complete search covers every page of the workspace list from the Admin API, which requires admin access. If you run on Claude Platform on AWS, it also covers every AWS account and region in use. The field to compare with the profile's ID is `user_profile_id`.